**Briefing: Claude Cowork Across Anthropic's CFO Organization, May 2026**

Alice Fong of Anthropic's corporate finance and strategy team reported on May 22, 2026 that her colleagues across the finance organization use many of the skills now packaged into Claude Cowork plugins for financial services. She gave examples from four groups.

**Finance and strategy.** Analysts build interactive forecasting and cohort dashboards themselves, starting from a prompt. No SQL or engineering involvement is needed. A daily digest of revenue and metrics lands in leadership's Slack at 7 am.

**Accounting.** The team uses Claude Cowork for bank reconciliations and GL-to-subledger reconciliations (GL stands for general ledger). Breaks, the items that fail to match, are classified, and reviewer commentary is drafted as a first pass. Flux, an analysis of changes in reported balances, runs on all three financial statements. Anyone on the team can put a question to Claude in Slack and receive a sourced answer.

**Corporate development and investor relations (IR).** Claude Cowork produces screening reports for three to four acquisition targets a day, built from notes and public data, and these are rolled up into memos in minutes. Fong writes that the team spends its time "on judgment and making the call, not on the first draft."

**Tax and treasury.** Questions on transfer pricing, the R&D credit and nexus are answered with primary-source citations. Indirect-tax and cash reconciliations run on the same skill pattern that accounting uses.

Two of the four groups, accounting and tax and treasury, therefore share a pattern for reconciliations, and both receive answers with sources attached.